**What's the right sequence for retiring a session while its agent is paused? I need its output files. We're on self-hosted Claude Managed Agents with the built-in roles.**

Work through three steps in this order:

1. Follow all the steps for stopping the session's sandbox.
2. Copy the files.
3. Archive the session.

Archiving comes last because it is irreversible and the session can lose `/workspace` at the stack's next check, which can happen immediately. Files that you haven't copied by then may be gone.

Check who set the pause, too. With the built-in roles, a session can be archived only by an administrator while an administrator's pause is in effect. The server API key counts as an administrator, so a pause sent with that key falls under this rule.